In a hurry, a regional sales manager wonders whether answering an AI's questions first is worth the delay before it builds his performance report. Austin Lau of Anthropic argued in June 2026 that it is, for tasks in Claude Cowork, the delegation workspace in the Claude desktop app. Clarifying questions bring out things the user didn't think to specify: which time period applies, what "good" means here, or which edge cases the user knows and Claude doesn't. The trap, Lau says, is assuming Claude already knows what is obvious to you. By his estimate, five questions answered up front cost 30 seconds, while discovering the same gaps afterwards costs time and tokens (the units of text a model processes) and is a pain to fix. So the manager should tell Claude in the prompt to ask its clarifying questions before beginning, then answer them.